If even one of three features stops being `active`, a platform can no longer use Enterprise Frontier Safeguards (EFS) for a customer who applied directly to Anthropic, and moving that customer's traffic is the way to end EFS. Catching such a change requires continued checks well past onboarding. The platform keeps calling `GET /v1/user_profiles/{id}` on the Claude API and looks at the statuses of `storage`, `cmek` and `human_review_exemption`.